Late one evening, Tomás finds that his quiz-night bot on Linux logs the number 2 every time it tries to push a score update. He had just moved the sending code into a worker thread.

That move is the cause. In the Zoom Video SDK on Linux, calling the command channel's `sendCommand()` directly from a background thread returns error code 2, `Internal_Error`. All SDK calls must be made from the GLib main thread. The Zoom plugin's Linux command-channel example in anthropics/knowledge-work-plugins fixes it with `g_idle_add()`, which queues work onto the GLib main loop:

```cpp
struct SendCmdContext {
    IZoomVideoSDK* sdk;
    std::string cmd;
};

static gboolean sendCommandOnMainThread(gpointer data) {
    auto* ctx = static_cast<SendCmdContext*>(data);
    IZoomVideoSDKCmdChannel* ch = ctx->sdk->getCmdChannel();
    if (ch) {
        ZoomVideoSDKErrors err = ch->sendCommand(nullptr, ctx->cmd.c_str());
        if (err != ZoomVideoSDKErrors_Success) {
            printf("[CMD] Send failed: %d\n", err);
        }
    }
    delete ctx;
    return G_SOURCE_REMOVE;
}

// In the background thread's code path:
auto* ctx = new SendCmdContext{m_sdk, command};
g_idle_add(sendCommandOnMainThread, ctx);
```

Returning `G_SOURCE_REMOVE` makes the scheduled send run once.